**Q: I already group plugins and skills by product in Claude's Analytics API, so chat projects should work the same way, correct?**

They don't. In the Claude organization Analytics API, the dimension for grouping chat project activity is `AnalyticsProjectGroupBy`, and it has only two values:

```
AnalyticsProjectGroupBy = "rbac_group_id" or "user_id"
```

The `"product"` value that plugin and skill grouping offer is absent for projects. You can group chat project activity by group with `"rbac_group_id"` or by user with `"user_id"`. The data itself is represented by the `AnalyticsProjectActivity` object, which holds per-project activity data for a given day.